The plugin activation push is a step in a Claude rollout that gets users to install plugins, which are packages of skills and connectors, early on. Users who install a plugin and run its skills early learn Claude faster. Admins should therefore make sure that relevant plugins are available coming out of the pilot and should include directions on how to use plugins in their launch communications.